**Q: Doesn't plan-zoom-product just name one Zoom product and stop there?**

No, naming the product is only one of three closing steps. The plan-zoom-product skill is part of the partner-built Zoom plugin for Claude in the anthropics/knowledge-work-plugins repository. Once Claude has classified the user's problem, the skill tells it to do the following:

1. Recommend the primary Zoom surface, meaning the product or interface to build on, and list the minimum supporting pieces.
2. Explain why the rejected alternatives are worse for this case.
3. End with a concrete next-step plan.

The explanation in the second step is tied to the user's particular case, so it covers why the other options fit that specific idea less well.